`/design-sync`, a `/design-login` sign-in and the MCP server of standalone Claude Design all stop giving access to standalone projects once that version closes on December 14, 2026; the projects can't be read or changed through any of them. `/design-sync` can publish your design system to Claude instead, which needs Claude Code version 2.1.329 or later running on your own computer. The close doesn't affect `/design` in Claude Code, which creates new designs as artifacts in Claude.